**Our policy says never ship an alias, always pin the dated model name. All I can find for Claude Haiku 5.5 is `claude-haiku-5-5`. Is that the alias?**

No, that is the model ID itself. `claude-haiku-5-5` is a fixed ID with no date suffix, and Claude Haiku 5.5 has no separate alias alongside it. Your policy comes from a pattern that does hold for Claude Haiku 4.5, which the Claude API accepts under two names: `claude-haiku-4-5-20251001` and the shorter `claude-haiku-4-5`. For Claude Haiku 5.5 on the Claude API there is one string, so both older names are replaced by it:

```json
{
  "model": "claude-haiku-5-5",
  "max_tokens": 16000,
  "messages": [{ "role": "user", "content": "..." }]
}
```

If a lint rule requires a date in model names, add an exception for this ID.